Where do you turn on Claude Platform when the task involves a federation rule, a federation issuer or a service account? One API in the organization management family handles all three kinds of resource, and its documentation is at `https://platform.claude.com/docs/en/manage-claude/wif-admin-api.md`. It is called the WIF Admin API.